Questions such as which Slack channels spend the most on Claude Tag, what kind of work the money goes to, and where total spend is projected to land are answered by one read-only report. You choose the period, and the only requirement for opening it is permission to view the Analytics dashboard. It offers no controls; spend limits are set on the usage page instead. The report is the dashboard's Claude Tag section, found at `claude.ai/analytics/claude-tag`.